An engineering lead at a logistics startup was weighing a move of an older internal tool onto Zoho's serverless platform. His questions ranged widely: what it would cost, how to structure the app, how to carry the existing system across, and whether resources could be managed from his coding assistant.

The Catalyst by Zoho plugin for Claude Code is aimed at that spread of questions. Catalyst by Zoho is a full-stack serverless cloud platform, and according to the plugin's listing in the Claude plugin marketplace, the plugin comes with Skills covering all Catalyst services, the SDKs, the CLI, architecture patterns, pricing, migration guides, and resource management through Zoho MCP tools. His cost question maps to pricing, his design question to architecture patterns, the move itself to the migration guides, and resource handling to the Zoho MCP tools. He can install it from https://claude.com/marketplace/plugins/catalyst-by-zoho.